**Worked Example: From Photo Audit to Updated Etsy Listings**

This example follows a hypothetical Etsy seller using Bulk Photo & Video Upload for Etsy, a Claude marketplace plugin that sends photos and videos from a folder to many Etsy listings and that can also set main photos and write alt text. Alt text is a written description of an image. The plugin's tasks are organised as named skills.

**The audit.** The seller begins by asking, "Which of my listings need better photos?" That question is what the find-photo-gaps skill is meant for, along with requests for a photo audit. The skill checks for four kinds of gap: few photos, no video, no alt text and a weak main photo. It then lists what to add first.

**The upload.** Suppose some listings turn out to have few photos, and the seller has a folder of new images. According to the plugin's marketplace listing, the work runs in three steps:

1. Claude matches each file to the right Etsy listing.
2. The seller checks the match.
3. The files are added.

The seller's review therefore sits between the matching and the upload.

**The finishing work.** With new images in place, the seller asks which photo should be first on one listing and also wants descriptions for its images. Both requests go to main-photo-and-alt-text, which chooses an Etsy listing's main photo and writes alt text for its photos. The same skill is intended for a seller who simply wants to change the main image. It addresses two of the gaps that find-photo-gaps looks for, the weak main photo and the missing alt text.